Missing required fields and wrongly typed values, like the string `"2"` standing in for the number `2`, are possible in tool inputs when a Claude model such as `claude-sonnet-5-6` calls a non-strict tool. Functions fed these inputs can fail at runtime. An agent is reliable only if its tool calls are guaranteed to conform to their schemas, so the Claude API offers strict tool use: set `strict: true` on the tool, and responses stopping with `tool_use` carry type-safe parameters.